# Troubleshooting a Human-Agent Team

Each symptom below matches a readiness gap described in Claude Academy's course "Building Effective Human-Agent Teams." The course recommends checking for these gaps before AI agents join a team's work, and the same checks help explain problems that show up afterward.

**Agents struggle to stay up to date.** Look at where the team's work lives. When most of it sits in private documents and direct messages (DMs), agents have trouble keeping current. What people and agents need should be open and searchable.

**The same work gets done twice.** Duplication follows from a lack of role clarity. Write down who owns what, and include the agents in that record alongside the people.

**An agent's output is thin, contains guesses, or has mistakes.** Check the agent's access. These three results are what an agent without access produces. Every teammate needs the right tools for the job, and agents count as teammates for this purpose.

**Finalizing an agent's work takes a long time.** Ask whether anything examines the agent's key work before a person sees it. A rubric, a test, or a second agent acting as reviewer can serve as that check, and having one shortens the time needed to finalize the work.

**Nobody anticipates the next step.** Find out whether the team has a north star, meaning a clear goal, that is written down and that everyone can point to. Lacking one, people and agents alike cannot be proactive about what the team needs next.